`references/orders.md` is the example domain reference file generated by `data-context-extractor`, a skill in the `data` plugin of anthropics/knowledge-work-plugins. It documents the fictional ShopCo's `FCT_ORDERS` table: location `SHOPCO_DW.CORE.FCT_ORDERS`, a description that includes the grain ("One row per order"), primary key `order_id`, hourly updates with a 15 min lag, and partitioning by `order_date`. The file then gives a table with the headings Column, Type, Description and Notes, the relationships to other tables, and sample queries.